Choice of model does not restrict access to live web lookups on several Claude platforms, but choice of platform determines which APIs carry them. For Messages API requests, every model can search on the Claude API, Claude Platform on AWS, Claude Models on Google Cloud (Anthropic managed) and Microsoft Foundry (hosted on Anthropic). For Managed Agents, availability on all models is listed for the first three of those platforms. The capability in question is the web search tool.